**Got HTTP 400 from the EFS activate endpoint and the error details hold no code. Did I malform the request?**

There's a specific refusal that looks like this. When you activate an External Storage (Anthropic's record of your customer-owned Amazon S3 bucket) through the Admin API for Enterprise Frontier Safeguards (EFS, in beta), Anthropic can refuse the bucket's AWS account ID, its bucket name, or its region. In that case the request returns a 400 error with no `error.details.error_code`.

Read the error's `message`, which says what to do. If your script logs only the error code, change it to print the `message` as well, since a refusal of this kind leaves the code absent.